**Q: The workshop's tau2-bench sweep reaches models through LiteLLM, and LiteLLM has `reasoning_effort`. Why not just use that to vary thinking and effort?**

It breaks on one of the models in the sweep. The tau2-bench reference in the eval-audit-and-sweep skill, part of the Picking the Right Model workshop, says not to use LiteLLM's `reasoning_effort` here because it maps to `thinking.type.enabled`, which Opus-4-7 (`claude-opus-4-7`) rejects. The skill instead patches tau2's `src/tau2/agent/llm_agent.py` to pass `thinking` and `output_config` directly, with values taken from the environment variables `TAU2_AGENT_THINKING` and `TAU2_AGENT_EFFORT`. For `claude-opus-4-7`, the sweep turns thinking on with `{"type":"adaptive"}`.